Each clinical trial protocol uses its own set of shortened terms, so a ready-made list needs two edits: entries that the protocol does not use come out, and new ones that it does use go in. That per-protocol customization is the instruction attached to 10.3 Abbreviations in the protocol template of the clinical-trial-protocol skill in Anthropic's anthropics/healthcare repository, where the starting list reflects the template's own usage.